For a science-education website, a developer is building an interactive lesson on how assistants such as Claude learn from people. The first mock-up shows a human writing out the one correct answer for a machine to copy, and the editor doubts that it depicts the method.

The technique to illustrate is RLHF, reinforcement learning from human feedback. It trains a pretrained language model, one that has completed its initial training on a large unlabeled body of text, to behave consistently with human preferences. The human feedback consists of ranking: people put a set of two or more example texts in order. The reinforcement learning process then encourages the model to prefer outputs similar to the higher-ranked ones. A faithful mock-up would have visitors order several sample replies from best to worst. Claude has been trained using RLHF to be a more helpful assistant.